**Why Claude ignores the end of a subdirectory `CLAUDE.md`**

If Claude follows the opening instructions of a subdirectory `CLAUDE.md` but not the closing ones, it may never have seen them. Starting with v2.1.309, Claude Code delivers just the beginning of an oversized file that loads on demand, and rules files that load this way, path-scoped rules included, are treated the same. A closing note points Claude to the Read tool for the remainder, but reading on is Claude's choice. The cause is the per-file size limit for on-demand files.